**I'm writing types for a customer's Enterprise Frontier Safeguards data. Can I use one enum for all the `status` fields?**

Use two, because the value sets differ. On a Claude Platform user profile, the overall Enterprise Frontier Safeguards (EFS) status is `programs.efs.status`, and it takes one of three values: `pending`, `active`, or `rejected`.

Below it, `programs.efs.features` describes what the approval covers. Every feature in there carries a separate `status` with only two possible values, `active` or `inactive`. So `active` is the one value that the levels share: `pending` and `rejected` belong to the overall status, and `inactive` belongs to individual features.